**Q: We know our test cases are tidier than real user messages, and we can't rebuild the set before Friday's review. Should I mention it, or just present the Claude API eval numbers?**

Mention it, and put it at the start. Any obvious divergence between the eval and production should be named up front, whether it lies in the cases themselves or in the interaction shape (single-turn versus long multi-turn or agentic). Readers need that information to calibrate how far the results transfer to the live product. One plain sentence can do it: "These cases are cleaner than typical production messages, and each is a single turn, while real sessions run longer." The reviewers can then weigh the scores with that gap in mind.